**Q: How can I see what rate limits my org has on the Claude API? Is there an endpoint for that?**

Yes. The Claude API has an endpoint called List Organization Rate Limits, documented in the organization Rate Limits reference on platform.claude.com. You call it with the GET method at this path:

```
GET /v1/organizations/rate_limits
```

It lists the Messages API rate limits for your organization. So the limits it reports are the ones that apply to the Messages API, and the scope of the listing is your organization. If you are searching the reference for it, look for the name List Organization Rate Limits or the path `/v1/organizations/rate_limits`.